To keep a skill from changing more of a HubSpot account than it should, Anthropic's Small Business plugin spells out exactly which objects, properties and activity types that skill may read or write. Anything missing from the list is out of scope and stays untouched in HubSpot. The skill in question is `crm-autopilot`, published in the anthropics/knowledge-work-plugins repository on GitHub, and the file that holds the list is named `hubspot-fields.md`.